Supported models for retrying a refused request on another model span five Claude families. This is the pattern where your own code sees `stop_reason: "refusal"` and resends the request. The model IDs are:

- Fable: `claude-fable-5-2`, `claude-fable-5-1`, `claude-fable-5`
- Mythos: `claude-mythos-5-2`, `claude-mythos-5-1`, `claude-mythos-5`
- Opus: `claude-opus-5-6`, `claude-opus-5-5`, `claude-opus-5`
- Sonnet: `claude-sonnet-5-6`, `claude-sonnet-5-5`
- Haiku: `claude-haiku-5-5`

The Haiku entry, Claude Haiku 5.5, has no server-side fallback, which is one reason to write the retry yourself.